Two Claude models can give different input totals for the same multi-turn conversation for a reason unrelated to tokenizers: how they treat reasoning from earlier replies. Where a model keeps all prior turns, earlier thinking blocks are counted. Where it keeps only the last turn, the API removes them before they can count. Reasoning in the current assistant turn is counted in both cases. These rules govern the `input_tokens` estimate returned by Claude's token counting endpoint.